**Continuing through a long list of RBAC Roles**

When an organization's roles do not fit in a single response, the Claude API hands back a cursor token that marks where to continue. On the beta List RBAC Roles endpoint, open only to Claude Enterprise organizations, that token arrives in the `next_page` field. Copy its value into the next request as the optional `page` query parameter. If a response contained `"next_page": "eyJjdXJzb3IiOiAicmJhY19yb2xlXzAxIn0"`, the follow-up call is:

```
GET /v1/organizations/rbac_roles?page=eyJjdXJzb3IiOiAicmJhY19yb2xlXzAxIn0
```